**Do we need a model-list endpoint on a Bedrock or Vertex pass-through gateway?**

*We're exposing a native pass-through for the Claude Office add-ins and it has no `/v1/models` route. I've been told the add-in needs one to sign in. Should I build it?*

You can skip it. That requirement applies to the `anthropic` format. When the manifest sets `gateway_api_format: bedrock` or `gateway_api_format: vertex`, the Claude for M365 add-in does not call `GET /v1/models`.

In those two formats, the add-in works from a built-in model list and sends test requests through your LLM gateway until one model responds. The gateway needs only its format's message endpoints: `invoke` and `invoke-with-response-stream` for Bedrock, or `:rawPredict` and `:streamRawPredict` for Vertex.